**Keeping parallel analysts from overwriting each other on one disk**

Several analyst agents share one disk in the Archil EDGAR demo from anthropics/claude-quickstarts, and none can overwrite the filing data or a neighbor's report, nor do they wait on each other. The reason is that every session holds write access only to its own `reports/<session>/` directory. It obtains that exclusive access with `archil checkout`, which hands a path to a single client, while the rest of the mount stays read-only. Archil calls this model, in which many sandboxes read a disk at once, shared mode.